# Why a screenshot and a broken spreadsheet report differently

At a game studio, artists upload screenshots to Claude while producers upload spreadsheets. The developer who gates those uploads lumps every file without a classification into one bucket, so a harmless image gets the same handling as a corrupted workbook.

The studio's server is an Inference hooks integration, a Claude Enterprise feature in which Anthropic requests an allow or deny verdict. File checks (beta) send it a file frame per checked upload, and `sensitivity_labels.type` separates the two cases:

- `not_applicable`: Anthropic doesn't read Microsoft Purview labels from this kind of file, such as an image or a text file. No `reason` field comes with it.
- `unreadable`: the file can hold a label, but something in the file itself prevented reading one. `reason` is `encrypted`, `legacy_binary`, `damaged`, `too_large`, or `null` when no other reason fits.

The developer can write a separate branch for each `type`.